An operations director named Graham keeps hearing developers praise a coding tool and suggest building business agents on the same foundation. He writes no software himself and asks why success at programming should matter for his department.

The README for the Claude Agent SDK recipes in anthropics/claude-cookbooks offers Anthropic's reasoning. It describes Claude Code as one of Anthropic's most successful products, but says this is not just because of its state-of-the-art coding capabilities. According to the README, the true breakthrough lies in something more fundamental: "Claude is exceptionally good at agentic work."

By agentic work the README points to abilities such as breaking tasks into steps autonomously and deciding which tools to use and when. It addresses its recipes to people who know Claude Code and want to use that power for tasks beyond software engineering, which is the case Graham's developers are making.